For offline tests of a ski resort's lift-staffing agent, an engineer is building a mock server with one annotated route per API path. The agent's quick model consults a stronger one mid-task, so she starts adding a second route for that consultation, then can't find a path or data notes to attach to it.

The feature is Claude's advisor tool, in beta, and the application doesn't call the advisor model itself. It sends a Messages API request with a tool of type `advisor_20260301`, and Anthropic runs the advisor server-side.

The tool's data handling terms list exactly one applicable endpoint: `/v1/messages` with the `advisor` tool. Her annotation for that route has two entries. Zero data retention is eligible, with restrictions for Covered Models such as Claude Opus 5.6. HIPAA is not eligible.